**Removing "Generated with Claude Code" from pull request descriptions**

Pull request descriptions from Claude Code carry the line `🤖 Generated with [Claude Code](https://claude.com/claude-code)` by default. You can substitute your own wording or drop the line through the `pr` string in the `attribution` object, placed in user, project, local, or managed settings. This key, `attribution.pr`, hides the text when it is empty:

```json
{ "attribution": { "pr": "" } }
```

Commit attribution and the session link have their own sub-keys, `commit` and `sessionUrl`.